**The batch group isn't in my workspace's rate limits output. So batch jobs there have no ceiling, right?**

They still have the organization's limits. By default, the workspace endpoint of Claude's Rate Limits API, `/v1/organizations/workspaces/{workspace_id}/rate_limits`, lists only overrides. When a group doesn't appear in `data`, the workspace has no override at all for it and inherits the organization-level limits for that group. Absence means inherited, not unlimited.

So if your organization has an `enqueued_batch_requests` limit on its `batch` group and the workspace overrides nothing there, that organization value is the one that applies. To read the number, call `/v1/organizations/rate_limits`, or repeat the workspace request with `include_inherited=true`. Both calls need Admin API credentials.